**Q: My MCP tool descriptions all look fine to me, but then I wrote the tools, so of course they do. Is there a practical way to spot what's missing?**

Test each description against requests people are likely to make to Claude, and add a sentence wherever Claude would have to guess. For a room-search tool named `find_available_rooms`:

- "Book me a room for six people." Claude might call `book_room` first, without the room ID only the search provides. Add: "Use this tool to get a valid room ID before calling book_room."
- "Who booked the boardroom at 2 p.m.?" The search shows only unbooked rooms. Add: "Do not use this tool to see who booked a room."
- "Find me a room with a projector." Claude might assume the results have projectors. Add: "It returns each room's ID, name, and seat count but no equipment details."